To stop Claude from opening with small talk, a developer of a real-estate listing writer begins the answer himself. His Claude API request ends with an assistant turn holding the words "Listing title:", and an earlier Claude model carried on from there. He now plans an upgrade to a Claude 4.6 model.

This technique is called a prefilled response, or prefill: the caller supplies the start of Claude's reply in the last assistant turn. Support for it ends with Claude 4.6 models and Claude Mythos Preview, so from those models on the final assistant turn cannot be prefilled.

Before upgrading, he deletes that trailing assistant turn and replaces the trick with an alternative. He states the wanted output in the prompt, since describing it exactly is advised for current models: "Begin your reply with the listing title."